The error `credential_read_only`, sent with status `400`, means that an update or delete targeted a Claude Tag Bundle credential that the Claude Tag API can only read. Such a credential has `read_only` (Java, PHP: `readOnly`; C#, Go: `ReadOnly`) set to `true`. To change or remove it, a person has to do so in claude.ai. The Claude Tag API is in beta and available to Claude Enterprise organizations only.